**Q: I assume Spotify's agent just opens a pull request with whatever it wrote and leaves all the checking to people. True?**

No. Spotify's background coding agent, built on the Claude Agent SDK, goes through a verification process before it sends a pull request. It runs formatting, linting, builds and tests to check that its changes are valid, shippable code. Anthropic's case study on Spotify says this step reduces manual review and repetitive engineering work. Human review is reduced rather than removed: in Spotify's effort to enforce explicit context propagation for its Java gRPC services, for example, Claude automated a majority of the implementation and engineers still reviewed the changes.